**Aren't the plugin skills in Claude Cowork fixed? Our close team has its own thresholds and format, and I assumed we'd each have to re-prompt every time.**

They aren't fixed. A plugin skill in Claude Cowork, such as `/variance-analysis` in the Finance plugin, is a starting point. You can customize it with your own practices and expertise, or save the task you've done as a skill of your own. A prompt like this covers either route:

```
Make what we've done in this task so far into a skill, or edit the /variance-analysis skill with my feedback.
```

After a few minutes of conversation, it runs with your standards from then on. Share the customized skill with your teammates and everyone on the close runs the same version, threshold, format and voice.